**From an "@report.pdf" mention to Claude's prompt**

A user types "@report.pdf" in an application, and the text of that file ends up in the prompt that Claude receives. Between those two moments, the application asks its MCP client to retrieve the document from a Model Context Protocol (MCP) server, using an address like `docs://documents/report.pdf`, and inserts the returned contents into the prompt. The document served at that address is an MCP resource, and this sequence is the usual way resources are used.